**I have three custom tools, and only one takes a big argument that I'd like to see as Claude writes it. What do I have to set in the Claude API?**

Two things. Add `eager_input_streaming` with the value `true` to the definition of the user-defined tool that needs it, and enable streaming on the request. That combination gives you fine-grained tool streaming, which delivers tool input without server-side buffering or JSON validation. The setting is made tool by tool, so mark only the one with the large argument. In the Python SDK, that tool's entry in `tools` looks like this:

```python
{
    "name": "make_file",
    "description": "Write text to a file",
    "eager_input_streaming": True,
    "input_schema": {
        "type": "object",
        "properties": {"filename": {"type": "string"}},
        "required": ["filename"],
    },
}
```

Guard your JSON parse for this tool, because its input can arrive partial or invalid.